A person removed from a customer's Claude organization can keep reaching a connector's MCP server for as long as an access token issued earlier remains unexpired, since removal doesn't invalidate it. The lifetime that the authorization server gave the token therefore sets the limit on that leftover access. What removal does end is Claude's signing of new identity assertions for that person, meaning the Claude-issued assertions of Enterprise Managed Auth, available on Team and Enterprise plans.